**Two sessions made from the same agent ID a week apart ran different configurations. What decides which one Claude Managed Agents picks?**

The form of the `agent` argument decides it. Agents in Claude Managed Agents (beta) are versioned resources, and an ID passed as a plain string, such as `agent=agent.id`, creates the session with the latest agent version. If the agent gained a new version during that week, the second session got it.

To name the version yourself, replace the string with an object. This Python example pins the session to version 1:

```python
pinned_session = client.beta.sessions.create(
    agent={"type": "agent", "id": agent.id, "version": 1},
    environment_id=environment.id,
)
```

The `environment_id` is required either way. Most session samples, this one possibly included, need changes on Amazon Bedrock.